**Q: What exactly does an Enterprise Frontier Safeguards application get reviewed for? Only EFS, or anything else?**

It can cover up to two more things. On Claude Platform, the application for Enterprise Frontier Safeguards (EFS, in beta) includes Enterprise Data Controls as well, so those don't need a submission of their own.

The other item depends on what your organization has today. Some models require data retention, and Anthropic calls these Covered Models. For an organization that already has Legacy zero data retention (Legacy ZDR), the same application also covers a data retention exemption for Covered Models. Legacy ZDR has to be in place beforehand, since the exemption doesn't turn it on.